**So I set `instructions` to null to wipe a Claude Tag Bundle's instructions, and the old text is still there. Isn't null supposed to clear it?**

A `null` that reaches the JSON body of Update Bundle does clear the instructions. The catch is on the client side: some clients drop a `null` field from the request, and when `instructions` is absent the API changes nothing. That is a likely reason your old text survived. Send an empty string, which also clears the instructions and avoids that problem:

```json
{"instructions": ""}
```

An empty string is the recommended way to clear Bundle instructions in the Claude Tag API, a beta for Claude Enterprise organizations.